Every lookup function Dario writes for his sailing app starts with a block of `if` statements checking that a latitude of 140 or a longitude of 500 has not slipped in. He would rather declare the valid range once.

With the Model Context Protocol (MCP) Python SDK, 2.4.0 or higher, he can place the limits on the tool's parameters as Pydantic `Field` constraints:

```python
async def get_forecast(
    latitude: Annotated[float, Field(ge=-90, le=90, description="Latitude of the location")],
    longitude: Annotated[float, Field(ge=-180, le=180, description="Longitude of the location")],
) -> Annotated[CallToolResult, Forecast]:
```

(`CallToolResult` is the result object, and `Forecast` is the Pydantic model for its structured data.) Constraints such as `ge=-90` become part of the tool's input schema, the description of which arguments the tool accepts. When a call breaks one of them, the SDK rejects it before the function body runs, so Dario's code never sees a latitude of 140. String limits like `min_length=2, max_length=2` are written the same way.